The tool runner is a helper in Anthropic's Claude SDKs that runs a developer's tools when Claude calls them, handles the request/response cycle, manages conversation state, and provides type safety and validation. Its release status is beta, and that status applies to every Claude model. No model has a version of the tool runner that has left beta. The Python SDK reflects this in its naming, since the runner is created through the beta namespace with `client.beta.messages.tool_runner`.